A cloud architect prototyped a desktop automation against the Claude API, in which Claude clicks through an old payroll client. His company buys its model access through Amazon Bedrock, and he assumes that the prototype will move over unchanged.

He needs to check the platform first. The prototype uses the computer toolset, the beta class in Anthropic's Python and TypeScript SDKs for computer use. As of October 2026, this toolset is available on the Claude API and on Claude Models on Google Cloud (Google managed). Amazon Bedrock, Microsoft Foundry and Claude Platform on AWS have the earlier beta versions of the computer use tool instead. Those versions take a different `tools` entry, and they need a beta header, which is a request header that turns on a beta feature. Moving to Bedrock therefore means changing both parts of the request.